**"Remove the block": what the error's advice leaves out**

"Remove the block" is one of the fixes suggested in the Claude API's 400 error for a thinking block bound to a different conversation, seen on preserved-thinking models such as `claude-fable-5-1`. Following it literally only moves the error to the next invalid block. The full manual fix:

1. Delete the named block and each `thinking` and `redacted_thinking` block after it.
2. If the history contains `role: "system"` messages or two consecutive messages of one role, delete all `thinking` and `redacted_thinking` blocks instead.
3. Leave every other block in place and resend.
4. Never restore the deleted blocks.